**Linking back to an existing chat or project in Claude Desktop**

To send someone to a particular conversation or project in Claude Desktop, start by copying the UUID from the end of that chat's or project's URL in Claude. That identifier goes at the end of a `claude://` deep link, which the app handles on macOS, Windows, and Linux. If the link lands on recent chats or on the projects list instead of the intended item, Claude has fallen back because the ID was absent or invalid. The formats are:

```
claude://claude.ai/chat/{conversation-id}
claude://claude.ai/project/{project-id}
```